**Group-based Claude Code settings: still a preview, or can any Enterprise org use them?**

Anthropic has made them generally available on Claude Enterprise plans, with one exception: organizations with HIPAA enabled are excluded. Group-based Claude Code settings let an Enterprise Owner give each group of members its own Claude Code server-managed settings in place of a single organization-wide configuration. So the answer for a given Enterprise organization depends on whether HIPAA is enabled. If it is, the general availability does not cover that organization; if it isn't, the feature is available to its Owners.